**Understanding why one segment is performing well**

When a sales report shows that Enterprise is working, the team may want to know why so it can replicate the result. Three angles help: how each rep performed, which industries or company sizes are converting best, and what characterizes the highest-value deals. A user can get all three in Claude.ai by continuing the conversation and asking Claude for a detailed analysis document on that single segment, a deep dive by segment.